Datasets that take in data with no monitor watching, datasets with heavy ingestion that no one ever searches, stale datasets and concentrations of errors are all gaps a user may want to find. Claude can answer these questions by auditing each dataset's monitoring, search and ingestion coverage, and by retrieving error summaries for the whole organization, which carry no search cost. It does this through the Bronto connector, the Claude marketplace link to Bronto's observability data platform.